Usage reports at an online tutoring marketplace suddenly show only the subject of each Claude call and never the school it came from. The code sets `X-Tags: school-42` as a client-wide default and adds `x-tags: algebra` per request, counting on both lines being sent.

The `anthropic` Python SDK 1.x matches header names case-insensitively. When it merges `default_headers`, `extra_headers`, `with_options(default_headers=...)` and the `ANTHROPIC_CUSTOM_HEADERS` setting, a later entry replaces an earlier one of the same name whatever its casing, including headers the SDK sets itself. The per-request tag therefore overwrites the default.

An application that needs both values joins them with a comma into one header value:

```python
extra_headers = {"X-Tags": ",".join(["school-42", "algebra"])}
```

If the code never relied on both lines arriving, nothing needs editing.